**The `install -d` command that starts a `data/` rebuild**

`sudo install -d` is the first step in rebuilding a lost `data/` directory, with no current backup, for a Claude Enterprise MCP tunnel on Docker Compose:

```bash
sudo install -d -m 0700 -o 65532 -g 65532 data
```

Next, store the connect token again, leaving the stack stopped, and put the certificates back. Once setup passes or the copy is done, create both containers again, unless switching to a certificate authority (CA) that setup added already did so. A new connect token adds one more task: an Owner revokes the old token.